A prompt prefix cached from a staging workspace will not be read by a production workspace on the Claude API, even though both belong to one organization. The same holds on Microsoft Foundry and Claude Platform on AWS. For Claude Models on Google Cloud (Google managed) and Amazon Bedrock, only the organization separates one cache from another. The prompt caching rule that makes each workspace build a separate cache on the first three platforms is workspace isolation.